**Q: Could my validator just rank Claude models by capability and approve any advisor that sits above the main model? I'd rather not maintain tables.**

A ranking only approximates the real behavior. For the advisor tool (beta, Messages API), the general rule sets two minimums. The advisor, which supplies guidance, must be at least as capable as the executor, which performs the task, and also at least as capable as Claude Sonnet 4.6. Equal capability counts, so "strictly above" would reject valid pairs.

That rule holds in general, but each executor has its own list of supported advisors, and the list decides. Names are a poor guide: Claude Opus 4.8 accepts `claude-sonnet-5-5`, yet Claude Sonnet 5.5 rejects `claude-opus-4-8`. Build the validator from the per-executor lists. An unsupported pair returns a `400 invalid_request_error`.